**What exactly is a "dream" in the Claude API?**

*A teammate keeps mentioning dreams and I saw `BetaDream` in a response. Sorry if this is basic, but what does one actually do?*

A dream is an asynchronous job. It reads two things, a memory store and past sessions, and then writes a reorganized version of that memory store. `BetaDream` is the name of the object that represents the job in the Claude API, and it is what the Archive a Dream endpoint returns.

The job has a status such as `pending`, `running`, `completed`, `failed`, or `canceled`. By default its result goes to a new memory store, leaving the input store as it was. The Dreams API is in research preview, so the object's shape may change.